The one-page attorney brief is what subpoena-triage, a skill in Anthropic's claude-for-legal litigation-legal plugin, tells Claude to generate when a non-lawyer has not reviewed a subpoena with an attorney. It covers subpoena type, issuing authority, deadlines, scope, objections and their strength, privilege and burden issues, proposed response posture, what could go wrong and what to ask. For finding a lawyer, the skill calls a professional regulator's referral service the fastest starting point: the state bar in the US, the SRA or Bar Standards Board in England & Wales, or the Law Society in Scotland, Northern Ireland, Ireland, Canada or Australia.